**A token refresh at `auth.claude.com` uses up the old refresh token**

A refresh call for a Linked billing customer (Claude Platform OAuth, a Beta Service) swaps out the refresh token that your app presented. The old token keeps one narrow use. The first time it comes back within 30 seconds, `auth.claude.com` issues a new access token and refresh token, and revokes the pair that never reached you. This exists so that an app can repeat a refresh after losing the response. One exception applies: a token that was under 30 seconds old when it was replaced gets `invalid_grant` instead.